A systems architect is drawing a diagram of a planned Claude Desktop rollout. The company will manage settings in a browser page that Anthropic hosts, and she has to label which data ends up where. A colleague has guessed that hosted settings mean that chats pass through Anthropic too.

That guess is wrong for Claude Desktop on third-party (3P), the standard app with a managed configuration that activates third-party inference mode. When the configuration is delivered through the Enterprise Admin Console, Anthropic stores the organization's user list and the settings that administrators save. Prompts still go only to the organization's inference provider, and conversations stay on the device.

Her diagram therefore places the user list and saved settings with Anthropic, draws the prompt arrow from the laptop to the inference provider, and keeps conversations on each laptop.